**I edited `prompt.txt` and `tools.json` for `v2` of my Claude eval. A colleague mentioned "before" copies. What do I save, and what is it for?**

Save a before/after snapshot pair for each file you edited, and drop the pairs in the variant directory. The naming pattern is `<name>.before.<ext>` for the earlier version and `<name>.<ext>` for the edited one. For your two files:

```
v2/prompt.before.txt
v2/prompt.txt
v2/tools.before.json
v2/tools.json
```

The claude-api skill's eval report depends on these pairs for its cumulative vs-baseline diff. Skip them and that diff is unavailable, with no error to alert you. The `baseline` directory doesn't need snapshots, since they apply to non-baseline variants only.